**How the Compliance API reports a change to organization settings**

The Compliance API activity feed, served by `GET /v1/compliance/activities`, lists activities for the caller's tenant. When organization settings are updated, the feed contains an activity of type `claude_organization_settings_updated`. The details of the change sit inside that activity, in an array called `updates`.

Each element of `updates` describes one setting. Its `type` field names the setting. Two further fields normally describe the change: `current_value` holds the value after it, and `previous_value` holds the value before it. Both fields are optional and both can be null, so a reader of the feed has to allow for a value that is missing.

Many settings are simple switches, and for these the two value fields are booleans or null. Four examples are `redact_content` for the content-redaction setting, `public_projects_enabled` for public projects, `web_search_enabled` for web search, and `geolocation_enabled` for geolocation. An entry that records web search being turned off looks like this:

```json
{
  "type": "web_search_enabled",
  "current_value": false,
  "previous_value": true
}
```

Two Claude features follow the same boolean pattern. The type `skills_enabled` stands for the Claude.ai skills setting, and `claude_api_in_artifacts_enabled` stands for the Claude API in Artifacts setting.

Most type names resemble the setting that they describe, but the memory setting is an exception. A change to the organization's memory setting is reported under the type `enabled_saffron`, which does not contain the word "memory". Its `current_value` and `previous_value` are booleans or null, like those of the other switches.